**`disableSideloadFlags` and local Cowork sessions**

`disableSideloadFlags` is a managed Claude Code setting. When an organization deploys it to a device through MDM, OS-level policy or a managed settings file, the Claude desktop app stops passing the plugins it manages itself, such as those synced from claude.ai, to Cowork sessions on the user's machine. The skills inside those plugins stay available, and so do the skills enabled for the user's claude.ai account. Before Claude Desktop v1.44121.0, these Cowork sessions failed at startup instead.